"Why is there a new, empty credentials folder in my user directory for a tool I never set up?" a database administrator asks after enabling a sandbox on his Windows laptop.

He had run the profile read grant of Anthropic Sandbox Runtime (srt), in its alpha Windows support. The grant lets sandboxed commands read parts of the user profile, except protected paths: locations that hold credentials, keys or tokens and are explicitly denied to the sandbox group. srt writes that deny before it grants anything. A deny needs an object to sit on, so the commonest of these directories are created empty, to carry it, where they do not exist yet.

A sandbox session cannot undo this. It cannot grant read access to a protected path, to anything inside one, or to a directory above one.